**How much could a longer cache TTL gain us on the Claude API, at most, given our actual traffic pattern?**

Replay your request timestamps once per TTL (time to live) that your platform offers, then compare. Each replay is a TTL walk: sort the timestamps and count a hit whenever the gap to the previous request is <= that TTL, since reads refresh the cache entry. The difference in hits between the durations is the ceiling of the longer-TTL lever on your real traffic, the most that switching could gain. If few gaps fall between the shorter and the longer duration, the difference will be small and so is the lever. Confirm which TTLs your platform supports before simulating, as availability can differ across platforms.